An entry reading "Picture cards, 18" has to be backed by a list of 18 words, since a counted set and its enumeration must match. The same consistency runs between materials and phases: no item is listed without a named phase that uses it. When a student page has students use something, the plan names it twice, once under Materials and once in the relevant phase. Anthropic's `k12-lesson-plan-creation` skill makes these checks hard requirements in its output contract.